**Briefing: the Code w/ Claude 2026 session on Claude Managed Agents**

Anthropic's Code w/ Claude 2026 program included a session titled "How to get to production faster with Claude Managed Agents." Its subject was how to build and deploy a production-grade agent at scale using Managed Agents, which is part of the Claude Platform. The session's page on claude.com offers a recording to watch.

Anthropic's description of the session starts from a problem. Building agents, it says, used to mean spending development cycles on four kinds of work:

1. Secure infrastructure.
2. State management, meaning keeping track of what an agent has done and where its work stands.
3. Permissioning, meaning control over what an agent is allowed to access or do.
4. Reworking agent loops for every model upgrade. An agent loop is the repeating cycle in which a model takes a step, receives the result and chooses the next step.

The description groups these four items as one layer and states that Managed Agents "now handles that layer for you." This is Anthropic's own claim about its product, made in the text that presents the session.

Both the title and the description point to production. The title speaks of getting there faster, and the stated scope named two activities, building the agent and deploying it, with two qualifiers: the agent was to be production-grade, and the work was to be done at scale.